**`~/.claude/jobs/<id>/tmp/` in Claude Code**

`~/.claude/jobs/<id>/tmp/` is the scratch directory of one Claude Code background session, the kind of session listed in agent view (research preview). When Claude calls its `Write` or `Edit` tool on files in this directory, no permission prompt appears. The directory is temporary: it is removed when the session is deleted. The path begins with `~/.claude` by default, or with the directory named by `CLAUDE_CONFIG_DIR` when that variable is set.